After an acquisition, a maker of vending-machine restocking software is told to buy Claude through its new parent's Microsoft account. Its route planner depends on Claude running scripts in a sandbox, and the lead developer wonders whether that survives the move or forces a change of model.

It survives. The code execution tool is available through the Messages API on every model, on four platforms: the Claude API, Claude Platform on AWS, Claude Models on Google Cloud (Anthropic managed) and Microsoft Foundry (hosted on Anthropic). The planner can keep Claude Sonnet 5.6 and its tool entry:

```json
{"type": "code_execution_20260120", "name": "code_execution"}
```

One model-level exception matters if the team ever switches. On Claude Haiku 4.5, programmatic tool calling (calling your tools from sandbox code) and REPL state persistence aren't available, so the newer tool versions behave like `code_execution_20250825`.